**How does Solve Intelligence protect confidential inventions?**

According to Anthropic's case study, Solve Intelligence, which builds patent AI on Claude, has never failed a security review. The study lists five protections. The company guarantees no model training, and it holds zero data retention agreements with its sub-processors. Data is encrypted both in transit and at rest. Solve Intelligence is also SOC 2 Type II certified, and it runs independent penetration testing. The case study gives these measures as the reason that firms trust the company with confidential inventions, treating security as part of the same trust question as legal accuracy.